Reconciliation, in a Claude Managed Agents webhook integration, means listing or fetching a resource to compare its real state with what the application has recorded. It is needed whenever every state transition must be observed. Webhooks alone cannot provide that: an event is dropped without a signal once its last delivery attempt fails (up to three are made per endpoint), events emitted before a subscription existed are never delivered, and events emitted while an endpoint was disabled are not replayed.